**Three conditions on EFS ZDR ratings**

EFS ZDR, the beta zero data retention arrangement under Enterprise Frontier Safeguards, comes with three conditions for anyone reading the Claude API feature eligibility tables. The EFS ZDR ratings cover `api.anthropic.com` and nothing else. The arrangement applies once the organization's setup takes effect, not earlier. And "not stored" refers to storage by Anthropic, because Sealed Safety Data goes to the organization's own storage.